**Doesn't my API key already determine the workspace?**

*I assumed the key alone was enough for calls from the Anthropic C# SDK. A colleague says that my personal key, which is scoped to the whole organization, needs something extra. True?*

Your colleague is right for that kind of key. When the API key is a personal key or a service account key scoped to the organization, you set the workspace ID yourself, and it goes in the `anthropic-workspace-id` request header. The C# SDK has a per-request option for selecting the workspace, so you can make the choice on an individual call to the Claude API. The condition to check is the key's type and scope: personal or service account, and scoped to the organization.